**Two routes to an EFS workspace**

Whether a Claude Platform workspace is new or already exists decides which Claude Console page you use to turn on EFS, a beta feature. Creating one happens at platform.claude.com/settings/workspaces, where the choices are made during creation. Changing an existing one happens on the Data retention page, after switching the selection at the top from **Organization** to the workspace. There, storage is chosen second and an optional encryption key third, followed by saving. The selection that comes before both is the card labeled **Enterprise Frontier Safeguards**.